The model constant for Claude Sonnet 5.6 is the named value that an SDK supplies for the model, whose Claude API ID is `claude-sonnet-5-6`. You obtain it by updating to the latest version of the SDK you use. This is one of the setup checks to make while replacing an older model ID in Messages API code.